Claude Mythos 5.2 matches Claude Fable 5.2 in capabilities, and Claude Fable 5.2 is built for demanding reasoning and long-horizon agentic work. Requests on the Claude API select it with the ID `claude-mythos-5-2`. Availability is narrower than for Claude Fable 5.2: Claude Mythos 5.2 is offered to organizations that Anthropic has verified through one of its verification programs. The Cyber Verification Program is one example of such a program.